**Why large screenshots run out of room sooner**

A developer who shares large screenshots in Claude Code hits a ceiling with fewer images than someone sharing small ones. The reason is that the number of files is only one of the constraints. Alongside the API's limit on how many images and PDFs fit in each request, Claude Code caps their total size per request, and bigger files use up that size cap faster.